**Which rates go in the spreadsheet?**

A subtitle-translation service has token counts from a trial on Claude Sonnet 5, and its developer wants a dollar figure that can sit fairly beside Anthropic's benchmark costs for that model. She is unsure what to multiply by.

Anthropic's cost-optimization benchmarks for Claude Platform price Claude Sonnet 5 at $2 USD per million input tokens and $10 USD per million output tokens. If her trial used 4 million input tokens and 0.6 million output tokens at those two rates, the sum is:

```text
input:  4.0 x $2  = $8
output: 0.6 x $10 = $6
total:              $14
```

An output token costs five times an input token at these rates, so the smaller output count makes up a large share of the bill. These rates are the basis for Claude Sonnet 5 figures and should not be assumed for Claude Opus or Claude Fable models.